A corporate accountant who has moved into stock research is checking a model of a company that has bought back its own shares. He wants to see where that shows up among the owners' accounts and what sign it should carry.

In the initiating-coverage skill, from the equity-research plugin in Anthropic's anthropics/financial-services GitHub repository, the Step 6 balance sheet template has five equity rows, with Treasury stock shown as a negative in parentheses:

```
EQUITY
  Common stock          XX
  Additional paid-in    XX
  Retained earnings     XX
  Treasury stock        (XX)
  Other equity          XX
TOTAL EQUITY            XX

TOTAL LIAB + EQUITY     XX
```

Common stock, Additional paid-in capital, Retained earnings, Treasury stock and Other equity lead to Total Equity. The next line adds total liabilities and equity together, and the template's balance check compares that figure with Total Assets.